Syncing partner segments, running a saved query or configuring Eulerian's audience engine can be requested from Claude in plain English when it is connected to a Eulerian Technologies account. Audience segments and external segments can likewise be built, searched and managed, and server-side user data workflows fall within reach too. The Claude marketplace listing attributes all of this audience work to the Eulerian Marketing Platform MCP.